A data engineer wrote his own loop for walking through uploaded documents: fetch a batch, check whether more remain, then pass the last item's identifier to get the next batch. The loop no longer compiles after an upgrade.

Version 0.122.0 (2026-08-27) of the Anthropic TypeScript SDK changed pagination for the beta Files namespace. `client.beta.files.list()` began returning `BetaFileMetadataPageCursor`, a `PageCursor<BetaFileMetadata>` with `data` and `next_page`. It replaced `BetaFileMetadataPage`, a `Page<BetaFileMetadata>` with `data`, `has_more`, `first_id` and `last_id`. On the request side, `FileListParams` switched to `page` and `ids` in place of `before_id` and `after_id`.

He can rewrite the manual loop around `next_page` and `page`, or use `for await` auto-pagination, which the release left unchanged:

```typescript
for await (const file of client.beta.files.list()) {
  console.log(file);
}
```